The traffic-move procedure for Enterprise Frontier Safeguards (EFS) on Claude Platform takes a customer's requests out of EFS in three ordered steps:

1. Review how to serve customers without EFS, since the workspace without EFS can also refuse the customer's requests once their approval ends.
2. If the customer holds their own bucket, ask them before anything moves.
3. Reroute the requests through the workspace without EFS, still sending the customer's user profile ID. A customer moving to zero data retention (ZDR) uses the workspace for ZDR traffic instead, unless the rules for stopping ZDR apply.